**Questions and answers: projects, large PDFs and Claude's computing environment**

*What is the "computing environment" behind file creation in Claude?*
It is a private sandbox inside claude.ai, provided by the code execution and file creation feature on Free, Pro, Max, Ultra, Team and Enterprise plans. Claude writes code there, for example Python or JavaScript, runs it, and uses common code packages to produce documents, spreadsheets and slides.

*Is it only for office files?*
No. Data analysis, debugging a code snippet and creating a GIF all run in the same environment.

*Can Claude use files already stored in my project?*
Yes. Files in a Claude project are reachable from the computing environment and stay in context at the same time, so Claude can reference them while it works.

*Does that put project data at risk?*
A project is one route by which data reaches a conversation, along with a user's prompt, artifacts and activated connections. Hidden instructions in an external file or website can trick Claude into leaking data, but only data it has access to through those routes. Monitor Claude and stop it if it touches data unexpectedly.

*What happens with a PDF above 30MB?*
The usual maximum is 30MB per file, but Claude can handle larger PDFs in the computing environment without placing them in the context window.

*Can Claude change a file's format?*
It can convert a document from one format to another while preserving or enhancing the content, such as a Word document into a presentation or an Excel spreadsheet into a Word report with commentary. Conversions can also be chained: one uploaded CSV can become a financial model, a memo that summarizes it and a PowerPoint of the results.